**Does signing in to my app with Claude also install my connector?**

*Lots of users start on our site and sign in with Claude there. I assumed they'd then find our connector already added in Claude. They don't. Bug?*

That's expected. Signing in to your product with Claude (a beta) doesn't add your connector to Claude. To guide users toward adding it, place a **Connect to Claude** button on the page that they see after sign-in, and point it at your listing URL:

```text
https://claude.ai/directory/connectors/SLUG
```

Swap `SLUG` for the slug of your connector's listing.